**Keeping an app safe, respectful and productive**

An application that accepts posts or comments from its users needs some way to maintain a safe, respectful and productive environment. The practice that serves this goal is content moderation, and it is critical for digital applications. Developers can build it with traditional machine learning or with a rules-based system, or they can have an LLM such as Claude moderate the user-generated content instead.